The Tasks reference file of the partner-built Zoom plugin, in Anthropic's knowledge-work-plugins repository, defines its own job and separates it from that of the rest-api skill's `examples/` directory. The file, `skills/rest-api/references/tasks.md`, is meant for endpoint discovery and inventory of the Zoom Tasks API. It points to `../examples/` "for orchestration patterns, not as the canonical source of path names."